Two days, one week and two weeks: these were the durations for initial setup, full prompt optimization, and restructuring an entire agent architecture around Claude's capabilities, respectively. The figures come from Anthropic's case study of a company that builds autonomous coding agents. That company is Emergent, whose CEO, Mukund Jha, called the Claude API integration straightforward and said it was in production within two days.